**A percentage built on a counter**

A brewery group's agent reconciles batch records across sites. The progress bar adds one to a counter at each stage and divides by the planned total, and it keeps a single "current stage" variable.

The job is a workflow run in Claude Managed Agents (beta), one execution of an agent-written program. Its stages are phases, declared in the `phases` list of `workflow_run.created`. Phases run one at a time, in the order of that list, each at most once, but the API doesn't guarantee it. The bar has to survive three cases:

- More than one phase is open, so it needs a set of open phases and not one variable.
- A phase arrives that isn't in `phases`, so it needs a generic label.
- A listed phase never starts, even in a run that completes.

The last case means the bar should close on `workflow_run.status_ended`, whatever the counter says.